`read:compliance_org_data` depends on the state of Anthropic's Compliance API even when the call goes to a different API. With this scope, a key reads plugins, connectors, and connector requests through the Admin API. For as long as the Compliance API is turned off, keys can't use the scope for those reads. The block is temporary: once the Compliance API is on again, keys can read plugins, connectors, and connector requests as before.